**Reading, changing or removing one RBAC group**

Removing a role-based access control (RBAC) group needs just its ID and results in a `DeletedRBACGroup`. Reading a group also needs only the ID, while changing one needs the ID plus parameters, and each of those two operations results in an `RBACGroup`. The Anthropic TypeScript SDK names them `delete`, `retrieve` and `update` on `client.organization.rbacGroups`, and all three use the path /v1/organizations/rbac_groups/{rbac_group_id}.

```ts
client.organization.rbacGroups.delete(rbacGroupID)                // DELETE
client.organization.rbacGroups.retrieve(rbacGroupID)              // GET
client.organization.rbacGroups.update(rbacGroupID, { ...params }) // POST
```